Curators at a natural history museum draft exhibit labels with a small tool that the museum's lone developer built on the Claude API. After reading about apps that identify each customer's traffic to Anthropic, he starts sketching a way to register every curator.

He can drop the sketch. The feature he read about is user profiles, which let Anthropic tell apart the traffic of end customers, meaning customers who use Claude through an organization's product or platform. Whether they are needed depends on who the requests are for, and an organization in which only its own company uses Claude doesn't need them. The curators are the museum's own staff.

The answer would change if the museum launched a gallery guide that visitors chat with. Then it would create a user profile for each visitor and send that profile's ID on every request made for them.